**Got `pause_turn` for the first time and aborted the run. Was that correct?**

*I lumped it in with `refusal`. Streaming from the Claude API, tools have `eager_input_streaming` set.*

Those two need different handling. On `pause_turn`, continue the turn. On `refusal`, stop. `schema_enforcement_failed` is treated like `refusal`: stop there as well.

What all three have in common is that you execute no tools on that response. Any `stop_reason` other than `tool_use` can interrupt a `tool_use` block mid-input, and with eager streaming the truncated arguments typically still parse as a valid partial object. So continuing after `pause_turn` doesn't include running whatever tool call appears in the paused response.